**What the Pinata plugin for Claude contains**

Pinata's plugin for Claude is a bundle of two parts. One is the Pinata MCP server, and the other is a skill whose name is written in lowercase as pinata. The Claude marketplace listing on claude.com names both in its one-line description: "Upload, share and manage files on Pinata from Claude: the Pinata MCP server plus the pinata skill".